How soon could `claude-opus-4-7` be retired? Not before April 16, 2027. This date is a lower bound, so the actual retirement could fall on that day or later, but never earlier. The model in question is Claude Opus 4.7, whose lifecycle status on Claude Platform is Active (legacy): it is still available, while Claude Opus 5.6 is the release that developers should consider migrating to.